**Yes or no: quick rulings on what scheduled deployments allow**

Each entry concerns Claude Managed Agents scheduled deployments, which start an agent's sessions on a recurring cron schedule.

**Is the feature generally available on any platform?** No. It has beta status on all three: the Claude API, Claude Platform on AWS and Claude Models on Google Cloud (Anthropic managed). The beta header is `managed-agents-2026-04-01`.

**Can one organization create 1,500 deployments?** Not within the standard maximum, which is 1,000 scheduled deployments for each organization. Contact Anthropic support if you need more.

**Can a deployment on a self-hosted environment have a memory store?** Yes, attached through the API or an SDK. The Claude Console deployment form does not currently offer memory stores for self-hosted environments.

**Can it also have a `github_repository` or `file` resource?** No. Both require a cloud environment.

**Are 4.x-generation models supported?** Yes, six of them: `claude-opus-4-8`, `claude-opus-4-7`, `claude-opus-4-6`, `claude-opus-4-5-20251101`, `claude-sonnet-4-6` and `claude-haiku-4-5-20251001`.

**Are Fable and Mythos models supported?** Yes: `claude-fable-5-2`, `claude-fable-5-1`, `claude-fable-5`, `claude-mythos-5-2`, `claude-mythos-5-1`, `claude-mythos-5` and `claude-mythos-preview`.

**Does the list include Opus, Sonnet and Haiku models from the 5 series?** Yes: `claude-opus-5-6`, `claude-opus-5-5`, `claude-opus-5`, `claude-sonnet-5-6`, `claude-sonnet-5-5`, `claude-sonnet-5` and `claude-haiku-5-5`.